Choosing the right Amazon Bedrock identifier for Claude Haiku 4.5 depends on how the model is being called, since Bedrock has two IDs for it. Calls made through the InvokeModel or Converse API go to the `bedrock-runtime` endpoint and use `global.anthropic.claude-haiku-4-5-20251001-v1:0`. On the main Amazon Bedrock offering, the same model goes by `anthropic.claude-haiku-4-5`.

```
bedrock-runtime:  global.anthropic.claude-haiku-4-5-20251001-v1:0
Amazon Bedrock:   anthropic.claude-haiku-4-5
```